Claude's memory is designed to focus on work-related topics, with the aim of making Claude a more effective collaborator. This affects memory imports from other AI providers, because Claude may not retain imported personal details that are unrelated to work. To add a specific piece of information yourself, use the "Tell Claude what to change or remove" box in your memory settings or ask Claude in chat.